**An alert for anything in S3 past the retention period**

*We have Enterprise Frontier Safeguards on Claude Platform with an Amazon S3 bucket. My plan: page on-call if any sealed data outlives the retention period, since all of it should be gone by then. Sound assumption?*

That assumption is too strong. In Enterprise Frontier Safeguards (EFS, in beta), Sealed Safety Data means prompts, responses, and model reasoning encrypted in Anthropic's format, and its retention period is up to 28 days after you send the request. The end of that period doesn't empty everything from an S3 bucket on Claude Platform.

Anthropic deletes an object from your bucket once everything in that object is past the retention period. There is an exception as well: old versions and some objects stay longer. An alert on any older data can therefore fire on expected leftovers.